A hotel group's Java service draws a map of which reservation-system URLs each stored login reaches. For a few logins, `pathPrefixes` comes back as `Optional.empty()`, and the developer is about to label them "all paths."

That label could be wrong. These are credentials in a Claude Tag Bundle, meaning secrets that Claude Tag adds to Claude's matching requests, and each has `readOnly` set to `true`. The Claude Tag API (beta, Claude Enterprise organizations only) doesn't reveal which paths a read-only credential matches. Its `path_prefixes` (Java, PHP: `pathPrefixes`; C#, Go: `PathPrefixes`) is always `null`, which appears as `Optional.empty()` in Java, `None` in Python and Rust, and `nil` in Ruby and Go.

An empty list is what matches every path. The developer should mark these rows "unknown" and look up the real paths in claude.ai.